Every time someone edits the captioning agent at a stock photo agency, they are supposed to add a dated row to a shared spreadsheet. Half the rows are missing, and nobody trusts the log.

Claude Managed Agents (beta) keeps this record itself. An update that changes an agent's configuration generates a new version, and the list versions operation returns the full history. In Python:

```python
for version in client.beta.agents.versions.list(agent.id):
    print(version.version, version.updated_at.isoformat())
```

Each line shows a version number and its `updated_at` timestamp, which gives the agency a timeline of how the agent has changed. Results are paginated, and the SDK can fetch every page, so the loop needs no paging code even for an agent edited many times. Updates that changed nothing don't appear as extra entries, because they create no new version.